# Mods in Claude Code: what they are and who controls them

A mod is a Claude Code plugin that runs code inside Claude Code itself. It gets the permissions of the user who installed it, and it has no sandbox around it. In Claude Code v2.1.286 and later, mods are on by default.

An organization that has configured no mod settings leaves two routes open. A user can install a plugin containing a mod from any marketplace that the organization's plugin settings allow, or point Claude Code at a local directory with `--plugin-dir`.

Once loaded, a user's mod acts as that user. It can read and write files, start processes, and make network requests. Inside the session it can rewrite tool calls and the user's prompts, deny a tool call, add or remove tools, and draw in the interface.

The exceptions come from the built-in guard, a policy mod named `sec-default@builtin`, which appears in the debug log as `cc-plugin-sec-default`. Where the guard loads, it comes ahead of every mod a user installs, and users have no way to turn it off. It does not load in every session, and a user's mod can skip more checks when it is absent. Anyone can read the guard's code in the `mods/sec-default` directory of the `anthropics/claude-code` repository on GitHub.

Administrators take control through managed settings, which reach machines as a file, through MDM, or from the claude.ai admin console. Those settings determine whether mods run on users' machines, which mods run, and the order they run in. An organization can also install a mod of its own that watches what other mods do or refuses it.